`oauth.onInsufficientScope` is the MCP Inspector catalog field holding a server's step-up policy, meaning what happens on a `403 insufficient_scope` response. It takes `reauthorize`, the default, or `throw`. The neighboring `oauth.dpop` field requests DPoP-bound tokens. It defaults to `false`, and the Inspector writes it to the catalog file only when it is `true`.